**On call tonight for our self-hosted agent environment. I figured the work queue could only be reached from SDK code. True?**

No, the Anthropic CLI (`ant`) reaches it too. For self-hosted environments, two command groups drive and monitor the work queue. `ant beta:worker` has the actions `poll` and `run`, and `ant beta:environments:work` has the actions `stats` and `stop`.

Both carry the `beta:` prefix, so `ant` sends the right `anthropic-beta` header without any extra argument. To see which flags an action takes before you run it, append `--help`:

```sh
ant beta:environments:work stats --help
ant beta:environments:work stop --help
ant beta:worker poll --help
ant beta:worker run --help
```